Sharing a review table beyond the privilege circle can waive privilege, because the table inherits the privilege and confidentiality status of the documents it was drawn from. A distribution note at the top of the output carries this warning and recommends keeping the review with the matter's privileged files and deciding on distribution deliberately. The note sits next to the work-product header, a top row taken from the plugin config's `## Outputs`. Both are added by the `/tabular-review` skill of the corporate-legal plugin (anthropics/claude-for-legal).